**Why Claude apps gateway may not see a developer's new group yet**

When a developer was signed in before an administrator put them in a new identity provider group, Claude apps gateway only picks up the membership after the next silent refresh or after the developer runs `/login` once more. This matters during two-team billing setup on AWS, which begins by placing the developer in a fresh group for the pair of teams. The example name for that group, covering the platform and data teams, is `team-platform-and-data`.